Conciseness instructions and the `max_tokens` parameter are two ways to shorten Claude API output and so reduce latency, the time until a response is produced. The first is a request in the prompt: ask Claude to be concise or to reduce its verbosity. The second is a hard limit on generated length. Once the response reaches `max_tokens` tokens, the API cuts it off, perhaps mid-sentence or mid-word, so post-processing might be required.